**Q: If I hide Claude's reasoning with `display`, that also keeps my agent's output small, right?**

No, those are separate goals with separate Claude API settings. Setting `thinking.display` to `"omitted"` removes thinking text from responses, but Claude generates the same tokens and your bill doesn't change. A hard ceiling on output comes from `max_tokens`. For a target that spans a whole agent loop instead of one request, set a task budget.

This fragment applies the first two:

```json
{
  "model": "claude-sonnet-5-5",
  "max_tokens": 8000,
  "thinking": {"type": "adaptive", "display": "omitted"}
}
```

Note that `display` can't accompany the `"disabled"` or `"between_tools"` thinking types; that combination returns a 400 error.